**6 seconds and 60,000 characters**

Six seconds is the longest a session holds out for its own browser to come back after a short disconnect; only then is a different browser chosen. The figure 60,000 is the number of characters up to which a `javascript_tool` result is kept in the conversation rather than written to a file. Both numbers describe Claude in Chrome as improved in Claude Code version 2.1.319.